`results.jsonl`, `traces/<id>_rep<k>.json` and `errors.jsonl` are the outputs of an eval runner built with the `/claude-api build-eval` workflow, which helps a developer measure a Claude-powered app. The runner is the script that sends each input to the app and grades the response. For every run it writes per-case scores to `results.jsonl` and saves each case's transcript as a trace file, where `<id>` is the case and `<k>` is the repetition number. `errors.jsonl` is a sidecar file that collects attempts that failed before producing a scorable output.